**Finding the right admin screen**

A logistics startup has engineers building a route-planning assistant that calls Claude from code, and an operations team that chats with Claude in the browser. The new IT lead signs in to one settings screen and cannot find the other team there.

Claude has two kinds of organization, each managed in its own place. A Claude Console organization is for building with the Claude API, and its administrators manage it in the Claude Console at https://platform.claude.com/settings/organization. A Claude Enterprise organization is for using Claude apps such as claude.ai, and it is managed from Organization settings in claude.ai at https://claude.ai/admin-settings.

The IT lead therefore opens the Claude Console for the engineers who build the route planner. For the operations staff, whose Claude Enterprise organization covers their claude.ai use, the place to go is Organization settings in claude.ai.